**Setting the workspace ID for `Anthropic::AWSClient`**

*We deploy the same Ruby code to several environments on Claude Platform on AWS, and I'd rather not hardcode the workspace. Can it come from the environment? Also, is this client generally available?*

Yes to the first question: set the `ANTHROPIC_AWS_WORKSPACE_ID` environment variable. The alternative is to pass `workspace_id:` to the constructor:

```ruby
client = Anthropic::AWSClient.new(workspace_id: "your-workspace-id")
```

As for availability, the Anthropic Ruby SDK's support for Claude Platform on AWS is in beta. `Anthropic::AWSClient` is part of the main `anthropic` gem, and it requires the `aws-sdk-core` gem, so add that dependency too. It is a different class from the SDK's Amazon Bedrock clients, `Anthropic::BedrockMantleClient` and `Anthropic::BedrockClient`.